**Shell command reach in the Claude Desktop sandbox**

Shell commands that Claude runs in the sandbox, the local virtual machine that Claude Desktop uses for Chat and Cowork on Claude for Government, work on three things: folders the user has attached, a scratch area, and read-only reference material such as skill and plugin directories. The rest of the user's files are beyond those commands. This describes the virtual machine only, since Code sessions run on the workstation itself.